The meeting-preparation use case in Anthropic's guide "The AI investment firm" describes an agent that works on both sides of an allocator meeting. Beforehand, it compiles the relationship history, recent communications and likely questions. Afterward, it logs the notes and follow-ups in the CRM, the customer relationship management system. The guide places this among the back-office tasks of investor relations and fundraising teams.